Renewing customer credentials worked yesterday for a museum audio-guide scriptwriter. Today nearly every attempt is refused with `unauthorized_client`, and a few return `invalid_grant`.

For Linked billing, the Claude API beta that charges usage to customers' own Claude organizations, this pattern is what follows a change to or archive of the app's operator service account, the non-human account that bills customers. `auth.claude.com` then answers refreshes like this:

| Token being refreshed | After a change | After an archive |
| --- | --- | --- |
| Working | `unauthorized_client` | `unauthorized_client` |
| Already revoked or expired | `invalid_grant` | `invalid_grant` or `unauthorized_client` |

The developer should look at **Operator service account** on the app's **Client authentication** tab in the Claude Console. After a change, customers whose tokens are used link again. After an archive, the app needs a new operator and every customer is unlinked and links again.